**Recipe: one binary that calls both the Messages API and the Admin API**

*Goal.* A Rust command-line tool sends prompts to Claude and also makes Admin API calls, using the beta `anthropic` crate. The key it uses for prompts isn't scoped to one workspace.

*Ingredients.* On top of the base crate, switch on two optional Cargo features. The first unlocks the Admin API, and the second provides the test mock as a dev dependency.

```bash
cargo add anthropic --features admin
cargo add --dev anthropic --features test-util
```

*Naming the workspace.* An unscoped key needs to be told where a request belongs. One method attaches the workspace to the whole client with `anthropic::ClientBuilder::from_env().default_header("anthropic-workspace-id", id).build()?`. A client built that way is unsuitable for the administrative half of the tool, because the Admin API rejects that header. The other method leaves the client alone and sets the workspace on each request's params:

```rust
let params = MessageCreateParams::new(
    "claude-opus-5-6",
    [MessageParam::user("Draft a two-line status update.")],
    16000,
)
.workspace_id("wrkspc_...");
```

*Testing the prompt path.* Write the sending code so that it accepts a client as an argument. A test then creates `anthropic::transport::mock::MockHttpClient::new()` as `api`, lines up a reply with `api.push_message(Message::mock("Hi"))`, and supplies `api.client()` as that argument. The code under test receives the queued message.